A publisher's manuscript-editing assistant works through novels chapter by chapter, and the conversation eventually nears the context window limit. It was built with Claude Mythos Preview on the Claude API, and the publisher now wants it on Claude Models on Google Cloud (Anthropic managed).

Threshold compaction, which summarizes older context at a token trigger, is in beta on that platform for both the Messages API and Managed Agents. Claude Mythos Preview isn't listed there, although three other Mythos models are. The supported set is Claude Fable 5.2, 5.1 and 5; Claude Mythos 5.2, 5.1 and 5; Claude Opus 5.6, 5.5, 5, 4.8, 4.7 and 4.6; Claude Sonnet 5.6, 5.5, 5 and 4.6; and Claude Haiku 5.5. Managed Agents adds Claude Haiku 4.5.

Switching to Claude Mythos 5.2 gives the assistant a listed model. Messages API requests then need a `compact_20260112` edit in `context_management.edits` and the `compact-2026-01-12` beta header.